**Briefing: guest policy and reply mode in Claude Tag**

*Scope.* The `anthropic_beta_claude_tag_slack_workspaces` data source in the Anthropic Terraform provider (public beta) returns a `settings` object for each Slack workspace set up in Claude Tag. Its members are `enabled`, which says whether Claude is on, `environment_id`, `guest_policy`, `instructions`, `model` and `reply_mode`. Two of them, `guest_policy` and `reply_mode`, describe Claude's conduct inside a channel, yet they are resolved in unrelated ways.

*Guest policy.* `guest_policy` determines what Claude does in a channel for the time that a Slack guest is in it. It has three forms, `allow`, `channel_only` and `restrict`, each a nested attribute. The value comes from the nearest settings level that sets one, which is the same rule that governs `enabled`, `environment_id` and `model`.

*Reply mode.* `reply_mode` describes how Claude takes part in the channel, and its four forms are `always_awake`, `automatic`, `mention_only` and `thread`. A channel is the only place that stores it. No settings level passes a reply mode on, so a workspace's `reply_mode` is null in every case.

*Reading a null.* The meaning depends on the object:

- On a workspace, null is the permanent value and says nothing about the reply mode of any channel.
- On a channel, null means that the channel has not stored a reply mode yet. Claude then follows the reply mode chosen in Slack, if one was chosen, and otherwise uses `automatic`.

*Caution.* Storing a reply mode on a channel cannot be undone. It may be changed to a different mode later, but it can never be cleared.